**Whole-company budget or a single workspace?**

A car rental firm runs a customer chat assistant in its Default Workspace and a damage-report drafter in a second workspace. The developer wants an overall ceiling plus a tighter one on the drafter, and is puzzled that a figure already appears although nothing was configured.

On Claude Models on Google Cloud (Anthropic managed), the Anthropic-run Claude API reached through a Google Cloud project, both controls are on the Claude Console's Spend limits page (`platform.claude.com/spending/spend-limits`).

For the whole organization, set **Monthly spend limit**. Until it's set, the field shows the usage tier's cap, which explains the existing figure, or **No limit set** if the tier has no cap. For the drafter, set a workspace limit. Any workspace can have one except the Default Workspace, so the chat assistant can't get a workspace limit while it stays there.